Letting a measurement specialist without any coding or engineering background apply and modify a visualization for an individual health facility was the goal behind a custom template built with Claude. A country team supplied its commonly tracked indicators, and the template ended up as an HTML dashboard. This was the test that the International Rescue Committee ran in its Burkina Faso pilot, as Kristy Crabtree recounted it in a Q&A with Anthropic.